The warning attached to the Claude API restrictions on `limited` networking cloud sandboxes in Claude Managed Agents (beta) is direct: do not replace another organization's key with an API key or access token from the session's organization. The session's organization is the Claude organization that runs the session. The supported path is to find the calls that the restrictions affect and move them out of the sandbox. For a call that can't be moved, check whether you can trust the organization that owns its credential.